**Trimming deleted accounts from an actor breakdown**

A per-actor cost table is sometimes wanted without users whose `actor` shows `deleted: true`. The Usage and Cost Analytics API (beta) can drop exactly those rows and nothing else: other identities and `actor: null` rows remain. The option works only when the request includes `group_by[]=actor`, so using it on a report grouped by `model` alone, for example, ends in a 400 error. Its name, shared with the legacy Claude Enterprise per-user reports, is `exclude_deleted_users`.